Sign-up from Claude is a benefit available to a Verified MCP connector in Anthropic's directory, the catalog of plugins and connectors that people browse inside Claude. The developer of such a connector can add Claude as a sign-in option. With that option in place, people can sign up for the developer's product while they connect to the connector.